A warehouse scheduling tool asks Claude Sonnet 5 to assign shifts under a dozen overlapping rules. The answers skip steps, so the developer has been stacking reminders into the prompt to make the model slow down. The tool runs at `medium` effort to save money.

Effort, the parameter that trades intelligence against token spend, is the first lever here. When Claude Sonnet 5 reasons shallowly on a complex problem, raise effort to `high` or `xhigh` instead of prompting around the symptom. Hard workloads that under-think at `medium` get the same treatment: increase effort first, then prompt directly if finer control is needed.

Some workloads have to remain at `low` effort for latency. For those, add targeted guidance to the prompt:

```text
This task involves multistep reasoning. Think carefully through the problem before responding.
```